The Claude in Chrome extension can connect to Claude Desktop and Claude Code. When that connection fails, the first move is to restart or update the extension itself. If Claude Code still isn't reachable, Claude Code should be restarted or updated next. Claude Desktop needs a restart or update when the Claude in Chrome toggle isn't active in the desktop app's Connector settings.